**`latest_version_id` and the per-build sequence**

`latest_version_id` is the first thing a release pipeline records for each new plugin build in the Claude Enterprise Plugins API. The upload comes next:

```
POST /v1/organizations/plugins/{plugin_id}/versions
```

The pipeline then checks the new version's `content_scan`. Promotion, meaning making the build the served version, is appropriate in two cases: `content_scan` is `null`, so no scan exists to check, or it reads `completed` with `pass` or `warn`. With any other result, the pipeline keeps the version's ID and does not promote the build during that run.